**Rolling a renewed certificate out to added hosts, one by one**

The first host of a Claude Enterprise MCP tunnel on Docker Compose has just renewed its certificate, or a new certificate authority (CA) is in place. Finish one added host before touching the next. Bring over `data/tls.crt` and `data/tls.key`, set owner `65532` with mode `0600`, and remove any copy left from the transfer. The files still aren't loaded at that point, because a proxy that keeps running misses files swapped in by `mv` or `install`. The closing step is creating both containers again.